A credential vault that already exists can be brought into Terraform by its vault ID. With the public beta Anthropic Terraform provider, an example of the command is:

```shell
terraform import anthropic_beta_vault.example_beta_vault '<vault_id>'
```

Replace `<vault_id>` with the ID of the real vault. The name `example_beta_vault` is a sample label, and the resource type that receives the imported vault is `anthropic_beta_vault`.